**Calling Claude on Anthropic-managed Google Cloud with a plain HTTP library**

Code that has no SDK client must assemble its own request to Claude Models on Google Cloud (Anthropic managed). The developer copies the URL from the docs page for the platform, and that URL carries the workspace ID. A Google access token proves who is calling. This leaves nothing for `x-api-key` or `anthropic-workspace-id` to do, and neither is sent. The credential travels as `Authorization: Bearer <Google access token>`.